# Configuring Quick Entry in Claude Desktop on third-party deployments

Administrators of Claude Desktop on third-party (3P) deployments shape the app's Quick Entry feature with three managed-configuration keys. One picks the shortcut that opens it, and two decide what users on macOS can bring in from other apps.

**The shortcut.** `quickEntryDefaultShortcut` ("Default Quick Entry shortcut", a string, since version 3.1623.0) applies only to users who haven't chosen their own shortcut in Settings. When it is unset, the built-in shortcut stays: double-tap Option on macOS and `Ctrl+Alt+Space` elsewhere. It accepts three kinds of value:

- A combination such as `Ctrl+Alt+K`: `Ctrl`, `Cmd` or `Super` paired with `Alt` or `Shift`, plus one key other than `Insert`, `Capslock` or `F5`. Names are case-sensitive.
- The string `off` for no shortcut. The boolean `false` is not a substitute.
- `double-tap-option`, on macOS only.

Claude treats any other value as unset. While Claude runs, other apps do not receive the shortcut, so it should be one that users don't need elsewhere.

**Screenshots.** `quickEntryScreenshotsEnabled` (boolean, since 3.6556.1) lets macOS users screenshot their screen or other apps' windows in Quick Entry. With it off, Quick Entry never asks for Screen Recording access, and another app's window that is mentioned with @ in a chat arrives without its picture. Screenshots pasted from the operating system's tools and pictures that Claude takes of its own content are unaffected. A local MCP server or desktop extension can still capture the screen (`isLocalDevMcpEnabled`, `isDesktopExtensionEnabled`).

**Open files.** `quickEntryFileSharingEnabled` (boolean, since 3.6556.1) lets macOS users attach the file that is open in another app's window. Off means no request for Accessibility access, and it holds even where that permission is already granted. An @-mentioned window then comes without its file. Claude's other uses of the permission, and files that users attach themselves, fall outside the key.